Playtesters found a dozen ambiguous rules in a board game's rulebook. The publisher's developer attaches `rules.md` to an agent session with the instruction "clarify these passages and save the file," and the save over the original fails.

Claude Managed Agents (beta) mounts file resources, the uploads attached to a session under `/mnt/session/uploads/`, as read-only. In-place edits are not possible, so the agent writes a modified version to a new path. The agent's working directory defaults to `/workspace`, a different place from the uploads directory. For a revised rulebook that the publisher can download, the prompt should name the outputs directory, which the Files API captures:

```
Read /mnt/session/uploads/rules.md, clarify the flagged rules,
and write the result to /mnt/session/outputs/rules-v2.md.
```

That example assumes `mount_path: "/rules.md"`, an enabled `write` or `bash` tool, and a cloud sandbox, since a self-hosted one has no `/mnt/session/outputs/`.